**Aren't Claude's "progress updates" just interleaved thinking under a new name? Both appear between tool calls.**

They share a location but are separate features. Interleaved thinking is Claude's reasoning between tool calls. Progress updates are not reasoning: they're short notes on what Claude found and what it does next, written for the person watching the agent.

One response may contain interleaved thinking alone, progress updates alone, or the two together. On the Messages API, setting `thinking.display` to `"updates"` with the `thinking-display-updates-2026-08-18` beta fills in the text of the progress updates and leaves the reasoning blocks empty. Under that setting, you can show every thinking block that has text and no reasoning reaches the screen.